Fifteen to 30 emails that an owner sent to customers and prospects are the best material for learning that owner's writing voice, by a margin that nothing else approaches, in the view of Anthropic's Small Business plugin. Logged CRM emails and notes come second, and the owner's website, newsletter or social posts come third. Last are three pasted examples that the owner says they were happy with. This ranking appears in the plugin's shared `voice-profile.md`.